A backend developer's entry for his dev box in `~/.ssh/config` tunnels a database port to his laptop and launches a command at login. Both work from his own terminal, yet neither happens when Claude Desktop opens a remote session to that box.

That is by design. With either SSH client, the device's OpenSSH client or the built-in one, the connection that carries the Claude Desktop session leaves certain settings off whatever the host's entry says. The forwarding settings are `ForwardAgent`, `ForwardX11`, `Tunnel`, `LocalForward`, `RemoteForward` and `DynamicForward`. The command settings are `RemoteCommand` and `LocalCommand`. Editing the entry or switching `sshTransport` won't turn them on for that connection, so the developer shouldn't count on the session's connection for his tunnel or login command.